**Q: I have `cleanupPeriodDays: 0` in my Claude Code settings.json and assumed zero is still a valid value. Also, my thinking summaries disappeared. Related?**

Zero is no longer accepted. Claude Code 2.1.89 changed `cleanupPeriodDays: 0` in settings.json to be rejected with a validation error; before that, the value silently disabled transcript persistence.

The missing summaries are a separate change from the same release. Claude Code 2.1.89 stopped generating thinking summaries by default in interactive sessions. To restore them, set `showThinkingSummaries` to `true` in settings.json:

```json
{
  "showThinkingSummaries": true
}
```